An engineer at a large publishing group is asked to feed Claude spending into the company's reporting system. The group uses Claude Enterprise on claude.ai. She searches the Claude Console for the parent organization, hoping to create an administrative key, and can't find it.

That absence is expected. Claude Enterprise parent organizations do not appear in Claude Console and carry no Admin API keys. The legacy Usage and Cost API, with its endpoints `/v1/organizations/usage_report/messages` and `/v1/organizations/cost_report`, takes Admin API credentials and is not available to Claude Enterprise organizations.

Her integration should call the Usage and Cost Analytics API, which is in beta, and authenticate with an Analytics API key. For a Claude Enterprise parent organization, the Analytics API key is the only path to this usage and cost data.